# Decision guide: a `user.message` event was rejected in a session with async tools

In Claude Managed Agents (beta, header `managed-agents-2026-04-01`), your application talks to the agent by sending `user.message` events. In a session with async tools, the API can refuse one. The questions below cover four known causes, though other causes are possible.

**What else was in the request?** While the session is at `requires_action`, a request that pairs the message with a `user.interrupt` event or a `user.define_outcome` event gets status 400. Move the interrupt to a request of its own. For an outcome, answer the calls first and define the outcome afterward.

**Has the session used up its budget?** A session that has reached its budget rejects messages with status 400. Raise the budget or remove it. When raising it, remember that a budget's amount is in cents, so "500" means $5.

**Which credential signed the request?** Two kinds can't be used for messages: a credential that Anthropic issued to the agent's environment, and a credential that Anthropic limited to one session. The status is 403 or 400. Send the message from your application.

**Does the workspace still allow the session's inference geography?** If it doesn't, the message gets status 400, and an answer to a call might be refused the same way. Allow the geography again. Until then, you can still interrupt the agent.

Status alone won't separate these cases, because all four can produce a 400. Among them, only the credential problem can produce a 403, so check the credential first when you see that status.